The build-dashboard skill, part of the Data Analyst plugin (`data`) in Anthropic's anthropics/knowledge-work-plugins repository, lists four situations it is meant for. They are creating an executive overview with KPI (key performance indicator) cards, turning query results into a shareable self-contained report, building a monitoring snapshot for a team, and needing multiple charts with filters in a single file that opens in a browser.